**Q: The site hosting our pirated images is outside the US. My understanding is that a DMCA notice may be the wrong tool there. Does the ip-legal takedown skill account for that?**

Your understanding is right, and the skill addresses it. DMCA §512 is US federal law, so the `/ip-legal:takedown` skill in Anthropic's anthropics/claude-for-legal repository tells Claude to raise a flag before drafting if the service provider, the content or the infringer sits outside US jurisdiction. Any one of the three triggers the flag. You may need an EU DSA (Digital Services Act) notice, a UK OSA (Online Safety Act) notice, or a local-regime instrument. Such an instrument may be needed instead of a DMCA notice or in addition to one.